A founder who isn't a lawyer wants to know where a legal plugin keeps the answers that decide how her memos are labeled and what happens when a document service isn't hooked up. In the corporate-legal plugin from Anthropic's anthropics/claude-for-legal repository, these come from Part 0 of the cold-start interview, which covers who uses the plugin, what is connected and the practice setting. After Part 0, the skill tells Claude to write three sections immediately after the first section of the config, per the template: `## Who's using this`, `## Available integrations` and `## Outputs`. They drive work-product header choice (the privilege header for lawyers, the "research notes, review with counsel" header for non-lawyers) and feature-fallback behavior across every skill in the plugin. She can find them in `~/.claude/plugins/config/claude-for-legal/corporate-legal/CLAUDE.md`.